**Q: I pasted my connect token at the prompt and nothing showed on screen. How can I tell it saved before starting the MCP tunnel? (Claude Enterprise, Docker Compose.)**

The prompt hides input, so check the file listing that the command prints. Run it from the deployment directory:

```bash
(
  sudo -v && printf 'Connect token: ' && read -rs TOKEN; echo
  [ -n "$TOKEN" ] && printf %s "$TOKEN" |
    sudo install -m 0400 -o 65532 -g 65532 /dev/stdin data/connect-token &&
    sudo ls -l data/connect-token
)
```

A good write shows `data/connect-token` with the current time and a size larger than zero. After that, the second and last step starts the stack from the same directory:

```bash
docker compose up -d
```